The alts-brief skill of Anthropic's Claude for Financial Advisors plugin offers to search the firm's document store, if one is connected, for the household's fund documents: capital call notices, subscription agreements, K-1s and quarterly letters. These often carry terms and dates that the platforms don't expose. The search is additive. When no store is connected, or a search finds nothing, the skill says so in one line and continues, and it never blocks or delays the brief on document search.